**Q: Python SDK 1.1.0: what's in it?**

Version 1.1.0 of the Anthropic Python SDK came out on 2026-08-26 with three additions. It added a new thinking display mode named `updates`, which was released as a beta feature. It added support for the Organization API endpoints. It also filled in `anthropic-beta` values that had been missing from the SDK. If your Python code needs the `updates` display mode or those Organization API endpoints, 1.1.0 is the release that introduced them. A later release, 1.10.0 on 2026-09-30, reported that the Organization API endpoints had become generally available (GA).